Hana runs monitoring for a game studio that is switching observability vendors. Of the two places registered for her organization's telemetry, one needs changing and the other should disappear. Her first hand-written attempt to change one used a PUT request.

The Anthropic TypeScript SDK handles a single telemetry destination through the beta resource `client.beta.organization.telemetryDestinations`, where updating is a POST. Each method takes the destination ID first:

```ts
const destinations = client.beta.organization.telemetryDestinations;
await destinations.retrieve(destinationID, { ...params }); // GET
await destinations.update(destinationID, { ...params });   // POST
await destinations.delete(destinationID, { ...params });   // DELETE
```

All three act on /v1/organizations/telemetry_destinations/{destination_id}. `retrieve` and `update` each return a `BetaTelemetryDestination`, while `delete` returns a `BetaDeletedTelemetryDestination`. The `params` object holds the request parameters.